**Before choosing a grading method for a Claude app's eval, what should I look at first?**

Look at the shape of the output. Every input in the eval needs the app's output turned into a score or a pass/fail, and the right method depends on whether the output space is constrained or open-ended.

A constrained output is a number, a label from a closed set, structured data or a pass/fail. A programmatic check suits it (exact match, JSON validating against a schema, a test passing), because the check measures the answer and not the phrasing. An open-ended output is free-form prose with many valid phrasings. A programmatic check is brittle there, so use a judge. One option is pairwise blind comparison, in which a judge reads the input and two candidate outputs and picks the better one.